Keeping a cached prompt unchanged while changing how much Claude reasons on just one message is possible on Claude Platform. Append a short instruction to that user message: `Answer directly without deliberating.` for a quick reply, or `Please think hard before responding.` for a difficult question. This technique steers adaptive thinking for that turn only.